**Q: I fire 20 Claude API requests at once, all sharing the same long prefix marked with `cache_control`. Why am I not seeing cache hits?**

It's a timing issue. With Claude prompt caching, a cache entry only becomes available once the first response starts. Requests launched simultaneously arrive before that entry is usable, so they have nothing to read.

Stagger the batch: send one request, wait for its response, and then send the other 19 in parallel. Don't leave too long a gap, since an entry lives 5 minutes unless you set the 1-hour duration. You can confirm hits on the later requests through `cache_read_input_tokens` in the response's `usage`, which counts tokens retrieved from the cache.